**Q: I keep activating my other `ant` profile, running one command, then activating the first one again. Surely there's a shorter way?**

There is. Anthropic's `ant` CLI for the Claude API can run a single command under a named profile (a saved login) and leave the default untouched. Pass a flag or set an environment variable for that command:

```sh
ant --profile <name> models list
ANTHROPIC_PROFILE=<name> ant models list
```

The two forms differ when `ANTHROPIC_API_KEY` or `ANTHROPIC_AUTH_TOKEN` is exported. From `ant` 2.17.0, `--profile` makes the request ignore those variables, whereas they still override a profile chosen with `ANTHROPIC_PROFILE`. Save `ant profile activate <name>` for when you want the default itself to change.